A product manager watches her users rewrite every machine-drafted email from scratch because, they say, it doesn't sound like a person. She needs to pick a model and isn't sure which quality should weigh most.

Attention, which builds AI agents for sales teams, faced that choice. According to Anthropic's case study, it tested several leading models before choosing Claude, and the deciding factor was tone. The reasoning was practical: outputs that sound robotic don't get used by reps, and then none of the downstream revenue gains appear. Stewart White, Attention's VP of Growth, said: "Claude was the only model that consistently produced warm, empathetic, and human-sounding outputs right out of the box." He applied this both to drafting emails and to giving feedback to a rep, and called the quality non-negotiable for winning users' trust. Attention went on to integrate Claude Haiku, Sonnet and Opus.